A Python script that drafts replies to apartment-rental inquiries always grabs the first item of Claude's response and treats it as the reply. On easy questions it works. On harder ones, the first item contains no reply text.

The cause is thinking in the Claude Messages API, where Claude works through a problem before it answers. Thinking comes back in `thinking` blocks placed ahead of the answer, so the first content block isn't always the answer. With adaptive thinking, Claude may not think at all about a one-fact question, which explains why the script only sometimes fails. Select blocks by type instead of by position, as in this Python SDK loop:

```python
for block in response.content:
    if block.type == "text":
        print(block.text)
```

The loop finds the rental reply whether or not a thinking block precedes it.